A category manager at a pet food maker sells mostly through large retailers, so he rarely sees what individual shoppers actually put in their carts. He wonders where a brand could get real purchase records rather than survey answers.

Subtotal is a service that connects brands to verified purchase history. The history comes from consumers' own retailer accounts, such as Amazon, Walmart and Target, and it covers what those consumers choose to share. That condition matters for how he reads the numbers: they describe purchases shared by consenting customers with his brand. The Claude marketplace plugin Subtotal: For Brands brings this data into Claude, where he can ask about purchases, items, brands and retailers in plain English. Using the plugin requires a Subtotal account with an active plan.